The ability to create IAM roles in an AWS account is enough to read the transcripts, review files and file metadata in an Enterprise Frontier Safeguards (EFS) bucket kept there for Claude. Broad S3 and KMS rights have the same reach, and either also allows deleting files or cutting off Anthropic's access. Weigh this before letting others into the account. To see which role deleted an object, and under which source identity, enable CloudTrail data events on the bucket, bearing in mind that lifecycle expiry is absent from those events.